Having a Zero Data Retention (ZDR) arrangement on Claude Platform on AWS doesn't mean it extends to every model. Certain models carry a 30-day retention requirement that holds unless the organization qualifies to run them under ZDR. These are called Covered Models, and Claude Opus 5.6 is among them, so a ZDR customer should check coverage ahead of the first request to `claude-opus-5-6`.